**Does a Priority Tier commitment factor into capacity once we move from Claude Opus 4.6 to Claude Opus 5.6?**

Leave it out of the plan. Customers who hold a Priority Tier commitment and migrate to Claude Opus 5.6 need to plan their capacity without Priority Tier. The migration checklist for Messages API code lists this for five starting models: Claude Opus 4.8, 4.7, 4.6, 4.5 and 4.1.

Two other items affect the same sizing exercise for a Claude Opus 4.6 workload. The same text can take more tokens on Claude Opus 5.6, so allow for higher counts in your limits and estimates. On the Claude API, move heavy traffic to the new model gradually.